A plant manager opens two dashboards in the morning meeting, one for operations and one for quality, and asks which parts of Claude for Manufacturing feed them and when they refresh.

The plugin, found in anthropics/claude-plugins-official, defines both feeds as contracts in `shared/contracts/`, files that fix the shape of the data a skill emits. `pulse-day-record.md` is emitted by `morning-plant-pulse` and feeds the Operations dashboard's trend, which the next pulse run reads; it belongs to chain 3, one of the plugin's numbered skill sequences. `quality-register-record.md` is emitted by two skills, `ncr-writeup` and `root-cause-capa`, and feeds the Quality Register dashboard, which is rebuilt on each run that writes a row; it belongs to chains 2 and 5.